**Cache matches and valid thinking depend on an intact history**

Keeping the prompt cache matching and later thinking blocks valid is the reason an agent loop on the Claude API leaves its history untouched after nudging a silent agent. A reminder's instruction ends when the next user message arrives, yet the entry itself stays where it was added, alongside all the assistant `response.content` collected so far. The entries treated this way are turn-scoped system messages, the beta `"role": "system"` items in `messages` marked `"clear_at": "next_user_message"`.